**Can timing tell me who wrote a custom tool result? Claude Managed Agents, async tools enabled.**

Only in one direction. In a session with async tools (beta), the stream of the thread that made a call carries at most one result event for that call. Compare that event with the moment you sent your own `user.custom_tool_result`:

- If the result shows up before you send yours, someone else wrote it. The server writes this event when it closes a call, and a script that the agent wrote can send it too.
- If the result shows up after you send yours, the question stays open, because the call ID doesn't reveal the author.

Don't read a matching ID that follows your send as proof that your result is the one on the stream.